A researcher who wants Claude to both write an analysis and execute it, whether as a Python script, an R script, or shell commands, can turn on Claude Science in Claude. There is a choice of where execution happens. Anthropic's cloud is the default location. The alternative is the researcher's own compute: their own computer, or a connected server, lab machine, or cluster.